**Q: I only have `roles/claude.user`, so the Claude Console won't open for me. Where do I get the `wrk...`-something value for Claude Models on Google Cloud (Anthropic managed)?**

That value is the workspace ID, and it starts with `wrkspc_`, as in `wrkspc_01AbCdEf23GhIj`. It's listed in the Claude Console under **Settings > Workspaces**.

Google Cloud IAM decides who can open the Claude Console, and of the three predefined roles, only `roles/claude.admin` on the project allows it. Since you can't get in, ask someone who can open the Claude Console to send you the ID. Each workspace has a different ID, so if your project has more than one workspace, tell them which one you'll be calling.